"RETURN FORMAT" is a block inside each tool `description` in the Claude Cookbook tutorial on Programmatic Tool Calling (PTC) for the Claude API, published November 24, 2025. It states whether the tool returns a JSON string holding an array (not wrapped in an outer object) or a single object, says to parse it with Python's `json.loads()`, and gives an example. The `get_custom_budget` description reads:

```
RETURN FORMAT: Returns a JSON string containing a SINGLE OBJECT (not an array). Parse with json.loads() to get a dict. Example: {"user_id": "ENG001", "has_custom_budget": false, "travel_budget": 5000, "reason": "Standard", "currency": "USD"}
```